**Q: I've heard the Claude Code iMessage plugin can't do tapbacks or edit messages. True?**

That's true, and it can't thread messages either. The iMessage plugin sends through AppleScript, which can send messages but cannot tapback, edit or thread; those three actions require Apple's private API. For people who need them, the plugin's README points to BlueBubbles (https://bluebubbles.app), with the caveat that BlueBubbles requires disabling SIP. Within the plugin itself, the assistant can send text and files with the `reply` tool and read history with `chat_messages`.